**Which parts of the last API request go into a Claude Code report**

Request metadata and fields from `CLAUDE_CODE_EXTRA_BODY` were dropped from Claude Code's user-submitted reports on September 15, 2026, in release 2.1.273. From the most recent API request, a report carried three things, together called model-behavior params: which model was used, the system prompt, and the tools. This trimming applied to reports from both `/bug` and `/feedback`.